**Where MCP servers, request metadata and output format go in a batch request**

Each request in a Claude API beta Message Batch can use up to 20 MCP servers, which are listed in the `mcp_servers` array. Options that shape the model's output, such as its format, are placed in `output_config`. Descriptive metadata about the request goes in the `metadata` object. All three are optional and sit inside the individual request's `params`.